**Q: I figured a memory store's name was only a label for humans. If I rename one via the Claude API, my agent won't notice, right?**

It can notice. A memory store attached to a session through `resources[]` is mounted as a directory that the agent reads and writes, and the store's name is used for that directory under `/mnt/memory/`. When you change `name` with the beta Update a Memory Store endpoint (`POST /v1/memory_stores/{memory_store_id}`), sessions created after the change use the new name for the directory. If your prompts or scripts refer to the store's directory by its old name, update them for the sessions you start after the rename.